Claude Code, as Anthropic's guide "The AI investment firm" describes it, is the product that an investment firm's engineers use to work in the firm's codebase. They can reach it from four places: the terminal, a code editor, the browser, or Slack. Engineers ask it to map a repository or to modernize legacy code, and it can turn a ticket into a pull request with changes across many files.